**We run a tutoring bot where sessions go on for hours. Do I have to write my own summarizer to keep the prompt from growing forever?**

Not necessarily. The Claude API has a beta feature for long conversations called compaction, which does the summarizing on the server. Once a request's input tokens reach the compaction trigger, which is 150K by default, the API automatically summarizes the earlier context. You don't decide when it happens or write a summarization call.

It works on Fable / Mythos 5/5.1/5.2, Opus 4.6+ and Sonnet 4.6+, and you enable it with the beta `compact-2026-01-12`. Your code keeps one duty: the API returns a `compaction` block, and you must send that block back on later requests by appending the whole `response.content` to your history.